A podcast hosting company's router turns the entire API response object into a string and hunts through it for category names. Stray matches follow, and its pattern misses any summary that runs over two lines.

A Claude API response keeps its output in `message.content`, a list of blocks that each have a `type`. Anthropic's ticket classifier, which calls `claude-haiku-5-5` through the Python SDK, takes the first block whose type is `"text"` and uses `""` if there is none. Its prompt asks for the summary in `<summary>` tags and the category in `<intent>` tags, so one `re.search` per tag extracts each part separately. The `re.DOTALL` flag lets a match span line breaks.

```python
import re

summary_and_intent = next(
    (block.text for block in message.content if block.type == "text"), ""
)
summary_match = re.search(
    r"<summary>(.*?)</summary>", summary_and_intent, re.DOTALL
)
intent_match = re.search(r"<intent>(.*?)</intent>", summary_and_intent, re.DOTALL)
```